`--no-browser` is the second of three ordered fixes for when `ant beta:sessions connect --web` (`ant` CLI 1.32.0 or later) fails to show a Claude Managed Agents session viewer. Work on the machine that runs the CLI:

1. Paste the printed URL into a browser's address bar within 2 minutes of printing.
2. If that fails or time ran out, press Ctrl+C, rerun with `--no-browser`, and paste the new URL.
3. If the new URL also fails, press Ctrl+C and rerun without `--web` for the terminal view.

With no browser on that machine, go directly to step 3, since the local server accepts no connections from other machines.